To start an operation on a Model Context Protocol (MCP) server under specification 2026-07-28, the client sends a JSON-RPC 2.0 message, since that format is mandatory for all traffic between MCP clients and servers. The message sets `jsonrpc` to `"2.0"`, carries an `id`, names the `method` as a string, and can add `params` with string keys. This client-to-server message type is called a request.

```typescript
{ jsonrpc: "2.0"; id: string | number; method: string; params?: { [key: string]: unknown } }
```